Leila is a computer science student evaluating domain-registration tools for a class project. She has no registrar account and no API key, and she wonders whether she can look around at all before signing up for anything.

With the Porkbun MCP server she can. This is Porkbun's official plugin in the Claude marketplace, exposing the Porkbun v3 API as native tools for AI agents. Its listing states that "The documentation-search and mock tools work with no credentials". Those two groups of tools are the ones named as usable without a key: the tools that search documentation, and the mock tools.

Leila can add the plugin through "Add to Claude" on its listing and have her assistant use the documentation-search and mock tools right away, without supplying credentials.